**Stopping the unavailable-model notice on Google Cloud**

A notice at launch, followed by a session on an earlier model version or on a Sonnet model, tells a Claude Code user on Google Cloud's Agent Platform (previously Vertex AI) that the project lacks the default model and no version is pinned. Sonnet is chosen only when no Opus version is available, and the substitute applies to that session. To silence the message, either pin a version of the model it names or enable that model in the project. This behavior is part of Claude Code's startup model checks.